# Worked Example: Giving Claude Read Access to Cloud Storage Through Claude Tag

A Claude Enterprise organization wants Claude to read reports from Google Cloud Storage. It uses the Claude Tag API, a beta limited to Claude Enterprise organizations, to add a `gcp_service_account_key` credential to a Bundle. The administrator has the service account's JSON key file saved as `service-account-key.json` and an Enterprise Admin API key for the request. The Python SDK call is:

```python
from pathlib import Path
import anthropic

client = anthropic.Anthropic()

credential = client.beta.organization.claude_tag.bundles.credentials.create(
    "capp_011CZkZjLP1cWxj5EtMmdgbq",
    display_name="Cloud Storage reports",
    allowed_hosts=["storage.googleapis.com"],
    auth={
        "type": "gcp_service_account_key",
        "key": Path("service-account-key.json").read_text(),
        "scope": "https://www.googleapis.com/auth/devstorage.read_only",
    },
)

print(credential.id)
```

The first, positional argument is the Bundle's ID. The printed value is the new credential's ID, which starts with `apc_`.

Inside `auth`, two fields are required beside `type`. The secret `key` must be the text of the JSON key file as a string, which is why the code calls `read_text()`. The `scope` holds one OAuth scope here; several scopes would go in the same string, separated by spaces.

`allowed_hosts` has a single entry because it lists only the Google APIs that Claude calls. Claude Tag fetches the access token from Google and adds it to Claude's request, and the token host needs no listing.

This example omits the optional `subject`, so Claude acts as the service account itself. Setting `subject` to a Google Workspace user's email address makes Claude act as that user instead. That option works only if a Google Workspace administrator has granted the service account domain-wide delegation.